Olu is designing a support-triage team that should pace itself against ten minutes, and he must decide whether the agents' lookups run in his own code or on the server. He wants their sense of time to stay current. In the Claude Cookbook recipe "Multi-agent teams under latency pressure and budgets" (Python, Messages API), the harness appends a clock line such as `[elapsed 252s / 600s]` to each request, so client-side tools are the better fit. Each client-side tool call hands control back to the harness, and the next request carries an updated line. Server-side tools run inside a response, where nothing can be injected. The more of an agent's work goes through client-side tools, the more up-to-date its clock stays. The recipe defaults to `claude-fable-5-1`, and the approach has not been fully tested on Claude Opus 5 and earlier models.